Devon handles IT for a regional nonprofit. A colleague has asked him to get the organization's Zoom account ready so that Claude can pull up meeting recaps and transcripts, and Devon needs to know which switches to flip and where they live.

The partner-built Zoom plugin in Anthropic's knowledge-work-plugins repository includes an OAuth setup guide for the Zoom MCP server that gives the path. In the Zoom web portal, Devon does three things:

1. Go to **Admin → Account Management → Account Settings → AI Companion**.
2. Enable **Smart Recording**.
3. Enable **Meeting Summary**.

Both settings should be on, because the guide calls these two AI Companion features prerequisites for useful semantic meeting search, meeting assets and transcript-rich recording content. They are separate from the OAuth scopes on the Zoom app, which still have to be configured.